**When a connected computer is needed for browsing in Chrome**

Having Claude browse in your own Chrome from a phone calls for a conversation with a connected computer, although Claude Desktop can be closed. Starting from the web calls for Chrome running and the extension signed in, and a connected computer becomes necessary in two cases: an organization that requires trusted devices, or the legacy message box showing **Chat** and **Cowork**. These are the requirements for the Claude in Chrome extension.